A systems administrator at an insurance broker checked an employee's directory record, found the correct address there, and could not see why Claude still received a different one at sign-in. The company runs PingFederate.

A correct directory entry proves little, because PingFederate's attribute contract system can pass the email through several layers before it reaches Claude: LDAP source → IdP adapter → adapter contract → SP connector → assertion. A mismatch at any one layer sends the wrong value. Claude needs the email asserted by single sign-on to match, as an exact string, the email that SCIM provisioning sent for that seat. The administrator should follow the email attribute end-to-end, checking its value at each layer in turn. This troubleshooting applies to Claude Enterprise plans and Console organizations that use SCIM provisioning.